**Default access** is the menu item an Owner selects to set a plugin's availability in a Claude Team or Enterprise organization. In **Organization settings**, go to the **Inventory** tab of **Plugins & skills**, or to the **Plugins** page if your layout has that instead. Open the menu at the end of the plugin's row, select **Default access**, and pick one of four values: **Not available**, **Available to install**, **Installed by default**, or **Required**. A menu that shows **Available** and **Added by default** means **Available to install** and **Installed by default**, respectively.